After many turns, a research agent's transcript may be full of search outputs that it has already used and no longer needs. A developer in this position wants those outputs gone while the shape of the conversation survives. The Claude API has a beta feature for the job, able to clear both old tool results and thinking blocks as the agent keeps running. Its name is context editing, and it requires the beta `context-management-2025-06-27`.